**Q: I'm new to the TypeScript Agent SDK. Which function do I call to send a prompt, and does it give me back one finished answer?**

Call `query()`, the SDK's primary function for interacting with Claude Code. Instead of a single finished answer, it creates an async generator that streams messages as they arrive. Its signature is:

```typescript
function query({
  prompt,
  options
}: {
  prompt: string | AsyncIterable<SDKUserMessage>;
  options?: Options;
}): Query;
```

It takes one object. `prompt` is either a string or an async iterable of `SDKUserMessage` values for streaming mode, and `options` is an optional configuration object. Read the returned `Query` with `for await`:

```typescript
import { query } from "@anthropic-ai/claude-agent-sdk";

for await (const message of query({ prompt: "Hello" })) {
  console.log(message);
}
```